The `.with_raw_response` property, found on each resource and on the client of the Anthropic Python SDK, gives access to the raw HTTP response of a call, including headers and other metadata. Nothing is lost by using it: `response.parse()` returns the object that `messages.create()` would have returned, so `message.content` remains available.

```python
from anthropic import Anthropic

client = Anthropic()

response = client.messages.with_raw_response.create(
    max_tokens=1024,
    messages=[{"role": "user", "content": "Hello, Claude"}],
    model="claude-opus-5-6",
)

print(response.headers.get("request-id"))
message = response.parse()
print(message.content)
```